A training company collected payment in advance for a six-session course and delivered two sessions this quarter. Its analyst, Giacomo, must work out how much of that money counts as earned and how much stays on hold.

The `revenue` type in the journal-entry skill of Anthropic's finance plugin prepares revenue recognition entries, including deferred revenue adjustments. It has three tasks: review contracts and performance obligations, calculate the revenue to recognize based on delivery or performance, and adjust deferred revenue balances. The entry debits deferred revenue (or accounts receivable) and credits revenue accounts by stream or category. For the fourth quarter Giacomo runs:

```
/je revenue 2024-Q4
```

Since recognition rests on delivery or performance, the contract and the record of sessions delivered are what matter for his course. The skill does not provide financial advice, and a qualified financial professional should review the entry before posting.